One model for every deployment: that is the wish of a developer whose recipe-scaling tool for restaurant chains ships on several clouds. The chains want their own staff, rather than Anthropic's, to review what safety monitoring finds, and the developer is tired of maintaining a separate model choice per cloud.

The Claude Fable family fits. Enterprise Frontier Safeguards (EFS) lets eligible customers have their team or the vendor's handle that review. For customer traffic, Claude Fable 5.2, Claude Fable 5.1 and Claude Fable 5 appear by name on the Claude API, Amazon Bedrock (bedrock-runtime), Claude Models on Google Cloud (Anthropic managed) and Claude Models on Google Cloud (Google managed). Claude Platform on AWS names no individual models and gives its support as "All models".

Support is in beta everywhere and runs through the Messages API. The developer's company needs Anthropic's approval before offering EFS.